A university lab's IT lead, Devendra, is testing folder restrictions for Claude Desktop on the Enterprise plan. He allowed each researcher's home folder and flagged it as not editable, but Claude's file tools changed files there anyway. A second test, an SSH session to a Windows workstation, gave the same result.

Both outcomes are known limits of the "Read only" mark, which owners set on allowed workspace folders in Organization settings > Capabilities (beta, Claude Desktop 4.29.0 or later). Normally the mark keeps Claude's file tools from changing files in a folder. It is ignored on folders that hold Claude Desktop's own data, and a home folder is one example. It also doesn't apply over SSH to Windows. For local work, Devendra should mark folders that hold no Claude Desktop data, and he should not count on the mark for SSH to Windows.